**Our old agent used `unrestricted` just for web lookups. Was that necessary?**

*Inherited a Claude Managed Agents setup. The agent only calls `web_search` and `web_fetch`, always against the same few documentation sites.*

It wasn't needed. An agent that uses only those two tools can run under `limited` networking as long as you can list the sites it relies on, and yours are a known handful. In a `limited` cloud environment, the `allowed_hosts` list governs `web_search` and `web_fetch` too, so put each site there as a bare hostname or a wildcard such as `*.example.com`. One side effect deserves attention: whatever you add to `allowed_hosts` also becomes reachable from the sandbox itself, including from `bash` commands. Managed Agents is in beta, behind the `managed-agents-2026-04-01` header.